**Advisor and orchestrator: the measured multimodel shapes**

Advisor and orchestrator are the names of the two shapes in which Anthropic measured a second model for balancing cost and intelligence on the Claude Platform. Both are multimodel architectures, which count as tradeoffs that exchange cost for intelligence. Anthropic describes the multimodel levers as narrower than prompt caching, which was usually the largest lever in its measurements. A walkthrough of both patterns is given in Anthropic's webinar "Building on the Claude Platform".